A data analyst wants Zoom's event notifications saved in the company's PostgreSQL database. The engineer helping her, Ravi, has to receive those notifications first, and his team is split between Node.js and Go.

These notifications are webhooks, and Zoom has four official samples for them under `github.com/zoom`. `webhook-sample` receives Zoom webhooks in Node.js, while `Go-Webhooks` is a webhook listener written with Go and Fiber, so either half of the team has a starting point. `webhook-to-postgres` stores webhooks in PostgreSQL, which is the analyst's actual goal. `zoom-webhook-verification-headers` shows custom header auth together with webhook validation.

Ravi can find the four under the Webhooks heading of `skills/general/references/community-repos.md`, in the Zoom plugin of Anthropic's `knowledge-work-plugins` GitHub repository.